Re-caching long system instructions every time a Claude conversation gets summarized is avoidable. It happens because a summary from threshold compaction (Messages API beta `compact-2026-01-12`) is new content for the prompt cache, and absent additional breakpoints its arrival invalidates the cached system prompt as well. Caching the instructions apart from the conversation keeps them valid and readable across repeated compactions, leaving just the summary to write. The way to separate them is a `cache_control` breakpoint at the system prompt's end.